# Case study: parsing server alerts into typed fields

An operations team wanted free-text alerts turned into records with a host, an address and a time. It used structured outputs, the Claude Platform feature that constrains Claude's JSON to a JSON Schema.

**Schema.** A regex in `pattern` was an option for each string, but built-in formats already covered the fields. Ten are supported: `date-time`, `time`, `date`, `duration`, `email`, `hostname`, `uri`, `ipv4`, `ipv6` and `uuid`.

```json
{
  "type": "object",
  "properties": {
    "host": { "type": "string", "format": "hostname" },
    "address": { "type": "string", "format": "ipv4" },
    "raised_at": { "type": "string", "format": "date-time" },
    "runbook": { "type": "string", "format": "uri" }
  },
  "required": ["host", "address", "raised_at", "runbook"],
  "additionalProperties": false
}
```

The object sets `additionalProperties` to `false` because every other value returns a 400 error.

**Model.** The team shortlisted Sonnet and Opus. Supported Sonnet models are `claude-sonnet-5-6`, `claude-sonnet-5-5`, `claude-sonnet-5` and `claude-sonnet-4-6`. Supported Opus models are `claude-opus-5-6`, `claude-opus-5-5`, `claude-opus-5`, `claude-opus-4-8`, `claude-opus-4-7`, `claude-opus-4-6` and `claude-opus-4-5-20251101`. The team picked `claude-sonnet-5-6` and noted that a move to an older model would call for a retest, since some rules and limits differ on Claude 5.5 and earlier models.

**Platform.** The service ran on Microsoft Foundry, where structured outputs are stable. The feature has the same status on the Claude API, Claude Platform on AWS, Amazon Bedrock, Amazon Bedrock (bedrock-runtime), and Claude Models on Google Cloud, whether Anthropic managed or Google managed.